Getting the current τ³ task set of Sierra's τ-bench, including the fixed airline/retail domains, depends on cloning the right repository. The original one, `tau-bench`, carries Sierra's own outdated label. The names do not all line up with the task set: the tasks are τ³, yet the CLI remains `tau2`. According to the setup guide for Anthropic's Picking the Right Model workshop, the maintained repository to clone is `sierra-research/tau2-bench`.